Geologists at a mapping company want a core-sample report writer built on a Claude Mythos model, with a way to make routine reports cheaper and difficult ones more thorough. Their developer has shortlisted Claude Platform on AWS and Microsoft Foundry (hosted on Azure).

What they describe is the effort parameter, which trades response thoroughness against token efficiency on a single model and is set through `output_config.effort` in the Messages API. Unfortunately, the shortlist holds the two cloud platforms that list no Claude Mythos model for effort at all.

Three offerings list Claude Mythos 5.2, Claude Mythos 5.1 and Claude Mythos 5 together: Claude Models on Google Cloud (Anthropic managed), Claude Models on Google Cloud (Google managed) and Microsoft Foundry (hosted on Anthropic). The developer can move to one of those, or keep the shortlist and pick a model from another family that it lists, such as Claude Opus 5.5.